# Decision guide: which thinking blocks to keep in Claude API history

Thinking blocks are the entries in a response's `content` that hold Claude's reasoning along with an encrypted `signature`. An application that manages a long conversation has to decide what happens to older ones.

**The user has started a new turn.** Send the earlier blocks. This is recommended rather than mandatory. The API decides per model whether to keep or strip them, and it charges only for those it keeps.

**The history should be shorter.** Outside a tool loop, omitting the thinking of earlier turns is permitted. A gap in the middle is not: a block that lies between two retained blocks can't be left out.

**Some blocks came from a different model.** Include them anyway. Any that the current model is unable to read are discarded by the API free of charge. Removing them on the client forfeits a fallback credit as well.

**Some assistant messages contain no thinking at all.** With adaptive thinking, those messages are valid, and that covers history generated by a model or a setting that didn't think.

**A block was truncated by `max_tokens`.** The API accepts it when a `user` message comes next.

**The conversation is moving to another platform or account.** Signatures work across platforms. Accounts are stricter for some models, whose blocks function only in the account that produced them or in one linked to it.

**The system prompt, tools or earlier messages are about to change.** On models with preserved thinking, each block is bound to the system prompt, the tools and the messages that precede it, so check whether the model in use is one of them before making the change.